**What a Claude Security fix job delivers**

The Claude Security plugin for Claude Code can turn confirmed scan findings into suggested fixes. Its fix job handles each selected finding as a *unit*, identified by an id such as `F1`. The script `patch_artifacts.py` renders the results into `<report dir>/patches/`, where four kinds of file appear: `F<n>.patch` holds a patch, `F<n>.md` is the note for a unit, `PATCHES.md` is a one-page index, and `patches.jsonl` has one machine-readable record per unit.

A patch file has two layers. The body is the raw diff that git wrote, `F<n>.diff`. Above its first `diff --git` line sits a header of `#` comments, which `git apply` ignores. That header names the finding, states the trust label, lists the three claims (`targeted`, `no_new_vulnerability` and `behaviour_unchanged`) with their evidence, and gives the one-line apply command. It also carries a coverage notice when `untested` is true, meaning that no test in the project's own suite exercises the patched code.

The trust label reads "verified by a panel of agents". Two reviewers make up the panel. One is the independent verifier. The other is a fresh reviewer who challenges the diff, looking for an attack path the change opens or a route it leaves open to the finding's exploit. The plugin's patch specification says the label the user reads is always this panel verification and never a "tested"/"untested" label.

`PATCHES.md` gathers the run on one page. It lists the patches written, each noted as verified by a panel of agents, with the coverage caveat flagged when `untested` is true. It lists the units with no patch, giving the number of attempts or saying that the finding was not confirmed, and why. It also records the paths the reviewers set aside and the apply instructions.